**What is actually going on under the hood with `/goal`? I figured Claude just decides for itself when it's finished.**

A separate model makes that decision. In Claude Code, `/goal` is a wrapper around a prompt-based Stop hook scoped to the current session. A Stop hook fires after every turn, and the prompt-based kind has a model perform the check.

Whenever Claude finishes a turn, Claude Code hands your condition and the conversation so far to the small fast model you have configured. That evaluator answers with one of three verdicts, not yet met, met, or impossible, and attaches a short reason. It doesn't run commands or read files independently, so word the condition as something Claude's own output can demonstrate.